A ski-rental reservation startup has twelve connectors and an OAuth app ready to publish. The founders would like everything submitted in one sitting.

For sign-up from your connector (signing in with Claude is in beta), the Claude Console's publishing dialog box might display **Include your connectors**. It accepts up to 10 connectors whose servers use the app's client ID, so twelve won't fit. The Console submits the selected ones right after the app. Each should be tested on its test page first.

Timing is the condition to weigh. Anthropic can turn on the **Continue with Claude** dialog box as soon as it approves the app, and people who sign up there need the sign-in button to return. The startup should include connectors only if it can show that button to everyone as soon as the app's status is **Active**.